An event ticketing monitor picks its site-checking function from a settings lookup. After a deploy with that setting missing, every attempt to open a web address is refused, and the developer suspects a bug.

This is deliberate in the browser toolset of the Anthropic Python and TypeScript SDKs (beta). The URL policy is the function that vets `navigate` URLs. When you pass `url_policy=None` in Python or `urlPolicy: null` in TypeScript, the SDK refuses each `navigate` to a URL. An empty value from configuration thus can't accidentally leave URLs unchecked. Restoring the setting so a real policy function is passed fixes the monitor.

TypeScript code needs extra care. A value of `undefined` leaves the option unset, exactly like omitting it, and without a policy the SDK checks no URL. A lookup that yields `undefined` therefore doesn't get the protection that `null` does.